A provisioning script for a real estate listings app creates a machine identity for Claude and then needs its ID for the next step. The developer's workaround is to list everything afterward and search by name.

That second call can go. In Claude Platform's Workload Identity Federation (WIF), the machine identity is a service account, and the Admin API's create endpoint returns the new object directly. Among its fields are `id`, `name`, `organization_role`, `created_at` and `type`:

```json
{
  "id": "svac_...",
  "name": "inference-worker",
  "organization_role": "developer",
  "created_at": "...",
  "type": "service_account",
  "...": "..."
}
```

In the Python SDK, when the result of `client.organization.service_accounts.create(...)` is stored as `service_account`, the script reads the `svac_...` value from `service_account.id`. The call requires an OAuth token with the `org:admin` scope.